**`created_at` on a Claude API `BetaWebhookEvent`**

`created_at` is one of the four top-level fields of `BetaWebhookEvent`, the payload object of the Claude API beta webhooks. It records when the event occurred. The value is a string containing an RFC 3339 timestamp, and its declared format is `date-time`. The field sits beside `type`, `id` and `data`, not inside the `data` object.